**My system prompt says "reserve the advisor for genuine uncertainty." Can I add the mid-conversation reminder on top of that?**

Leave the reminder out altogether. With the beta advisor tool in the Messages API, an executor model decides when to consult a higher-intelligence advisor model. The mid-conversation nudge is a user message that pushes an under-calling executor toward making that call. Your system prompt contains restraint language, which asks the executor to hold back, so the two instructions conflict.

This applies to any similar wording that tells the model to call the advisor sparingly, not only that exact phrase. If your agent loop already has a step that appends the nudge after tool results, skip that step for conversations that use such a system prompt.